Every time a shipyard updates its inspection-checklist plugin, someone files a ticket asking an admin to confirm its company-wide access. The developer of the yard's deployment tool wants a step that can run on every deploy.

The Plugins API handles this with an installation setting, which controls who can use an organization-owned plugin. Send one request with an Enterprise Admin API key that has the `write:plugins` scope:

```
POST /v1/organizations/plugins/{plugin_id}/installation_settings/{target}

{"installation_preference": "required"}
```

`{target}` is `organization` or a group's `rbac_group_` ID. The body's only field, `installation_preference`, is mandatory and takes `required`, `auto_install`, `available` or `not_available`. The call creates the setting or changes its current value, then returns it. Sending the value the target already holds changes nothing, so repeat runs are harmless.

Writing the `organization` target ends inheritance of the marketplace's default. Only Claude Enterprise organizations without HIPAA readiness enabled can use this API; Claude Console organizations cannot.